**Avoiding a grant on resource `*` for the Bedrock identity**

Two of the permissions for a self-hosted Claude Managed Agents server on Amazon Bedrock are scoped to resource `*`: `bedrock:ListFoundationModels` and `bedrock:ListInferenceProfiles`. They cover the server's reading of Bedrock's model lists, and the purpose of that reading is to let agents use models that came out after the server's release. If you can do without it, turn the reading off by setting `inference.list_models` to `false`.